**Seeing what Claude has stored about you**

Farah, a marketing analyst, changed product lines last month and wants to read what Claude currently holds about her work instead of guessing from its replies. Her Enterprise organization still has Claude's legacy memory experience, used by a small number of Team and Enterprise organizations. It is recognizable by **Memory** in **Settings > Capabilities**, or by a **Generate memory from chat history** setting in the updated Settings layout.

Settings lets her view her memory exactly how Claude sees it. In the updated layout, she goes to **Settings > Your Claude** and selects "Manage" next to **Your memory**. In the older layout, she goes to **Settings > Capabilities** and clicks "View and manage memory." In the same place she can add information about her new product line as an edit.